# Scoring whether Claude's output is valid JSON

To find out in Python whether a response from the Claude API is valid JSON, try loading it. Calling `json.loads(text.strip())` either succeeds or raises `json.JSONDecodeError`, and an evaluation can convert those two outcomes into scores: 10 for success and 0 for the error. Code-based grading, which verifies the syntax of generated code, wraps this check in a helper named `validate_json`:

```python
import json

def validate_json(text):
    try:
        json.loads(text.strip())
        return 10
    except json.JSONDecodeError:
        return 0
```